**An agent that remembers why**

For a community theater's props department, a volunteer built an assistant that looks up items, checks which show has reserved them, and proposes swaps. She keeps a homemade notes file so the assistant can recall its rationale when the stage manager asks a follow-up question.

Combining two Claude API features covers this need: tool use, which lets Claude call her lookups, and thinking, which lets Claude reason before answering. Together they support an agent that reasons between tool calls and carries that reasoning from one turn into the next. Her application sends thinking blocks back to the API during the tool loop. Because models differ in which earlier blocks they keep, she should confirm the rule for her chosen model.

Kept reasoning has a price. If Claude Opus 5.5 thinks for 3,000 tokens, that costs $0.06 as output, and those tokens return as input on the next turn.